# How updates reach Claude Code and its plugins: the April 23, 2026 changes

Updates in Claude Code involve three parties: the author who publishes a plugin, the user whose plugins update, and the administrator who sets limits. Versions 2.1.118 and 2.1.119, both dated April 23, 2026, changed something for each.

The author's part starts with a tag. Claude Code 2.1.118 added a command that creates release git tags for plugins, with version validation:

```bash
claude plugin tag
```

Git tags matter on the user's side when one plugin places a version constraint on another. In 2.1.119, a plugin pinned in this way began to auto-update to the highest git tag that satisfies the constraint. Auto-update can also skip a plugin because of another plugin's constraint, and 2.1.118 made such a skip visible in two places: the output of `/doctor` and the Errors tab in `/plugin`.

An administrator can restrict plugin marketplaces with `blockedMarketplaces`. Version 2.1.119 carried a security fix for this setting, after which its `hostPattern` and `pathPattern` entries were enforced correctly. A blocklist built on those entries should be paired with that version or a later one.

For tight control over updates there are two environment variables. `DISABLE_AUTOUPDATER` is the looser choice. `DISABLE_UPDATES`, new in 2.1.118, goes further and completely blocks all update paths, so even a manual `claude update` is stopped. Order matters when combining these controls: a machine frozen on 2.1.118 with `DISABLE_UPDATES` would not receive the `blockedMarketplaces` fix from 2.1.119.